**No scheduler, no fan-out logic, no stream merging**

Running several agents on one job might seem to require code that splits the task, launches workers and merges their output streams. With Claude Managed Agents (beta), an application still opens a single session and consumes a single stream, however many subagents take part. The choice of when to hand work off belongs to the coordinator agent, which acts through delegation tools that a multiagent session supplies to it automatically.